**Our Messages API repos use ten different Claude model strings. What do I replace them with for Claude Opus 5.6, and am I finished after that?**

On the Claude API, each one becomes the same ID:

```text
claude-opus-5-6
```

It takes the place of `claude-opus-5-5`, `claude-opus-5`, `claude-opus-4-8`, `claude-opus-4-7`, `claude-opus-4-6`, `claude-opus-4-5`, `claude-opus-4-1`, `claude-sonnet-5`, `claude-sonnet-5-5` or `claude-sonnet-5-6`.

The search and replace is only the first step. A request that succeeds on your current model can return a 400 error on Claude Opus 5.6 when nothing but the ID has changed. What needs fixing depends on where each repo starts, so work through the migration checklist for each starting model.